**Looping over text chunks from Claude in Python**

When a Python program needs only the words of a streamed reply, it can iterate over plain text pieces. The code below asks Claude Opus 5.6 a question through the Claude Messages API and writes out each piece immediately:

```python
import anthropic

client = anthropic.Anthropic()

with client.messages.stream(
    max_tokens=1024,
    messages=[{"role": "user", "content": "Explain server-sent events briefly."}],
    model="claude-opus-5-6",
) as stream:
    for text in stream.text_stream:
        print(text, end="", flush=True)
```

The Anthropic Python SDK pieces at work are the `with` block around `client.messages.stream(...)` and the `text_stream` iterator.